Rafael is prototyping a virtual-events desktop app and would rather adapt running C++ code than start from blank files. He wants to know which Zoom capabilities already have samples.

The zoom-meeting-sdk-windows skill, part of the partner-built Zoom plugin in Anthropic's knowledge-work-plugins repository, lists examples with complete working code for the Zoom Meeting SDK for Windows. They cover JWT authentication, raw video capture with YUV420 (recording vs streaming), and SDK-rendered video containers for a custom UI. Others handle breakout rooms, chat with rich formatting, live transcription and closed captions, and local MP4 recording with a permission flow. The last two cover screen share raw data capture and sending raw data as a virtual camera, microphone or share.

For his event app, Rafael could begin with `examples/authentication-pattern.md`, then add `examples/breakout-rooms.md`, `examples/chat.md` and `examples/send-raw-data.md`.